**Q: I've never written a custom skill for Claude. What does a finished skill.md look like?**

Anthropic's sample "Brand Guidelines" skill is a good model. A skill is a folder of instructions that Claude loads when relevant, and skill.md is its core file. The file must begin with YAML frontmatter holding two required metadata fields, which in the sample read:

```
name: Brand Guidelines
description: Apply Acme Corp brand guidelines to all presentations and documents
```

The Markdown body then has six sections: Overview, Brand Colors (hex values such as #FF6B35 for Coral), Typography, Logo Usage, When to Apply (PowerPoint presentations, Word documents for external sharing, marketing materials and client reports) and Resources, which points to a resources folder containing logo files and font downloads. Skills require code execution to be enabled.